An accounting team that wants Claude's help with closing the books at month end, preparing journal entries, reconciling accounts, generating financial statements, analyzing variances or supporting a SOX (Sarbanes-Oxley) audit can use a plugin that Anthropic built for those six jobs. Cowork, the agentic desktop application from Anthropic, is the main environment it was designed for, and Claude Code can run it too. It is called the Finance & Accounting plugin and lives in the anthropics/knowledge-work-plugins repository on GitHub.